**Q:** The compiler rejects `*res.Name` on a response struct from the Anthropic Go SDK. I expected a nullable string to come back as `*string`. What's the actual type?

**A:** It's a plain `string`, so drop the asterisk. The Anthropic Go SDK declares every field of a response struct as an ordinary value type, with no pointers and no wrapper types, even when the property is nullable. The details a pointer would normally signal live in a separate field named `JSON`, which holds metadata of type `respjson.Field` for each property. This illustrative struct shows the layout:

```go
type Animal struct {
	Name   string `json:"name" api:"nullable"`
	Owners int    `json:"owners"`
	Age    int    `json:"age"`
	JSON   struct {
		Name        respjson.Field
		Owners      respjson.Field
		Age         respjson.Field
		ExtraFields map[string]respjson.Field
	} `json:"-"`
}
```

Read the value from `res.Name` and its metadata from `res.JSON.Name`.